**Q: Approval keyboard shortcut in Claude Desktop does nothing on the first press. Bug?**

It's intended. Claude Desktop v6.6395.0 (2026-11-17) changed approval shortcuts so that they need a second press when keyboard focus is outside the approval card, the card where Claude asks for your approval.

In that situation the first press only moves focus to the button. Wait a moment, then press the same key again to confirm. The two-press rule is tied to where focus is: it applies when focus sits somewhere other than the approval card.